**Lab spend that looks too small**

A research administrator at a materials institute, Wen, filters Claude costs down to the scientists' research tooling. The total is lower than the lab heads' accounts of daily use would suggest.

Wen is using the legacy Get Per-User Cost endpoint, `GET /v1/organizations/analytics/user_cost_report`, which is open to Claude Enterprise organizations with a `read:analytics` API key. The `product` value `science` is Claude Science. Use of the Claude Science plugin in chat and Cowork, however, can be reported under `chat`, `cowork` or `chat_cowork_unified` (Cowork's features inside claude.ai chat) instead. Looking only at `science` can miss that plugin use, so Wen drops the filter and groups by product to see every surface per scientist.

```bash
curl -G https://api.anthropic.com/v1/organizations/analytics/user_cost_report \
    -H 'anthropic-version: 2026-10-21' \
    -H "Authorization: Bearer $ANTHROPIC_API_KEY" \
    -d 'starting_at=2026-09-01T00:00:00Z' \
    -d 'group_by[]=product'
```

New integrations should call `GET /v1/organizations/analytics/cost`.